The meeting orchestration layer is the second of four layers in the iOS Meeting SDK architecture described by the Zoom plugin, a partner-built Claude plugin in Anthropic's knowledge-work-plugins repository. It consists of two parts, given as "state machine + delegate fan-out". In the layer list it comes after the UIKit/SwiftUI app layer and before the SDK adapter layer.